**Checklist for taking over an MCP tunnel that someone else installed**

Before debugging an inherited Claude Enterprise MCP tunnel, record these facts about it. Each one changes which troubleshooting steps apply or removes a known cause of connector failure.

1. **Is it a research preview tunnel?** Have an Owner or Primary Owner open its page from **Organization settings > Tunnels** in claude.ai. A **Beta** badge, a **Beta token**, or the absence of a **Connect tokens** section marks it as one. In that case, find the release. The current troubleshooting steps cover it from release 3.0.0 onward. On anything older, upgrade from research preview or contact your Anthropic account team.
2. **Which tool deployed it?** Unless a step says differently, Helm commands expect `values.yaml`, and Docker Compose commands expect you to be in the install's deployment directory. Argo CD, `kubectl apply` and Kustomize installs use the Helm instructions where their tool has none of its own.
3. **What is the install name?** If it isn't `mcp-tunnel`, substitute the real name in each step and command.
4. **Which organization lists it?** A connector can use the tunnel only if the connector's organization shows it under **Tunnels**.
5. **Does the page show Needs certificate?** Claude sends no requests to the tunnel in that state.
6. **Do connector URLs line up with routes?** Each URL's subdomain must match a route in every install, and the URL must include the MCP server's path, for example `/mcp`. Requests for unknown names don't arrive at the proxy; correct the URL or add the route.
7. **On Docker Compose, what does `config/tunnel-client.yaml` hold?** The subdomain also has to be listed under `servers`. The value of `proxy.url` should be `http://mcp-proxy:8080`, which you check together with the proxy's logs when the tunnel client's `doctor` command fails its `local proxy` check.